**Getting a local file to Claude's Python code**

When Claude runs Python with the Messages API's code execution tool, the code works in a container on Anthropic's infrastructure, and local data has to be sent there first. The developer begins by uploading the file, and the upload returns an identifier called a file ID. Next, that ID goes into the message sent to Claude. The upload is done with the Files API, and the block that carries the ID in the message is named `container_upload`.